The Salesloft integration on the Claude marketplace lets users put questions to Claude on five subjects: deals, accounts, contacts, conversations and pipeline status. Its listing also says what the replies rest on. According to that listing, the answers are grounded in real engagement data, call transcripts and deal activity.